On his MacBook, Tomás starts a development server in one terminal and asks Claude Code to request a page from it. The site loads in his browser, but Claude's command can't connect, so he has been copying responses into the chat by hand.

The restriction comes from Bash sandboxing, the Claude Code feature that runs Claude's shell commands in a sandbox with limited file and network access. On macOS, the fix for a sandboxed command that can't reach a server on localhost is to set `sandbox.network.allowLocalBinding` to `true`. The setting isn't limited to his server's port: it opens every localhost port to sandboxed commands.

This fix applies to macOS. Linux and WSL2 use a pattern in `sandbox.excludedCommands` instead. If his organization requires Bash sandboxing, Tomás should save the change in `~/.claude/settings.json`, because Claude Code can then ignore changes in a project's `.claude` settings files.